The workspaces are split and tested at a sports-club membership platform, so its developer looks for the last agreement to sign before customers apply to Anthropic for zero data retention (ZDR). She sees nothing new in the Verification Portal and guesses that the Enterprise Frontier Safeguards terms the company accepted earlier must be enough.

They aren't. On Claude Platform, the Enterprise Frontier Safeguards terms don't replace the **Platform Zero Data Retention terms**. With approved and unapproved customers' traffic separated, an admin who is allowed to accept those terms must accept them in the Verification Portal, so she needs to find out who that is. If the terms don't show, the vendor asks its account team. After acceptance, the team checks that access is on.